"Whose name is this running under?" asks a new manager at a parcel-locker company, pointing at the cluster service that has Claude classify support messages. Nobody wants it tied to whichever engineer set it up.

Workload Identity Federation (WIF) on Claude Platform fits. Under WIF, code calls Claude as a service account: a named identity in the organization that isn't a person. Its access is scoped to one workspace, and it holds a short-lived access token with no key to create, copy, or rotate.

WIF needs an identity provider, a service that gives the workload a signed token saying what it is. The company's Kubernetes cluster qualifies. An organization admin sets up WIF in the Claude Console, following the guide for that provider. If `ANTHROPIC_API_KEY` is still set on the service, the SDK uses it and doesn't look for WIF.